Research across several sources can be split among duplicates of the lead agent in Claude Managed Agents (beta), each working in its own thread with a fresh context window. No second stored agent is needed for this. The lead, called the coordinator, lists itself in `subagents.predefined_agents`, next to any specialists given as plain ID strings or as `{"type": "agent", ...}` references. The entry that does it is `{"type": "self"}`, allowed once per roster and shown to the coordinator under its own name.